No message lands in anyone's inbox when the trusted certificates of a Claude Enterprise MCP tunnel change. That silence matters because someone holding both a connect token and a setup token can add a certificate authority (CA) of their own and run a proxy that Anthropic trusts. Since Anthropic won't send an email about it, spotting an unfamiliar CA depends on the organization's own tunnel change monitoring.